`null` is the value that clears a Claude Tag setting, making a Slack channel or workspace inherit it again. Leaving a setting out of the request doesn't clear it, since an omitted setting keeps its value. In Python, pass `None`. After this Claude Tag API request (beta, Claude Enterprise only), the response has no instructions and only the inherited ones apply:

```python
client = anthropic.Anthropic()

channel = client.beta.organization.claude_tag.slack_channels.update(
    "slch_011CZkZmRt4vNq8sHbYw2KdX",
    settings={"instructions": None},
)

print(channel.settings.instructions)
```